Rafael translates technical manuals as a freelancer and subscribes to the Claude Pro plan. After a problem the help articles did not solve, he wonders whether a paying individual can ever get a human at Anthropic to look at it. He can. Pro and Max plan users belong to the group with full support access, together with owners of Team and Enterprise plans and Admins of the Claude Console. Full access has three parts: all of the help documentation, Fin (Anthropic's AI support bot), and further assistance from the human Product Support team. That team helps through the support messenger, since Anthropic offers neither phone nor live chat support. Rafael starts with Fin, and when his issue needs more investigation, Fin passes it to Product Support.